**Testing a telemetry destination with AWS credentials**

AWS credentials authenticate a telemetry destination test when the request goes through Claude Platform on AWS. curl's `--aws-sigv4` option signs the POST for the `aws-external-anthropic` service in the chosen region, `--user` supplies the access key ID and secret, and two headers add the session token and the workspace ID:

```bash
curl https://aws-external-anthropic.$AWS_REGION.api.aws/v1/organizations/telemetry_destinations/$DESTINATION_ID/test \
    -X POST \
    -H 'anthropic-version: 2026-10-21' \
    --aws-sigv4 "aws:amz:$AWS_REGION:aws-external-anthropic" \
    --user "$AWS_ACCESS_KEY_ID:$AWS_SECRET_ACCESS_KEY" \
    -H "x-amz-security-token: $AWS_SESSION_TOKEN" \
    -H "anthropic-workspace-id: $ANTHROPIC_AWS_WORKSPACE_ID"
```

This is the AWS form of Test a Telemetry Destination.